**Questions and answers about Things (AppleScript)**

*What is it, and where is it listed?*
Things (AppleScript) is listed in the Claude marketplace as a Claude Desktop Extension. The application it connects to is Things, described in the listing as an award-winning personal task manager.

*How does Claude Desktop reach Things?*
The integration between Claude Desktop and Things works through AppleScript automation. The extension offers a set of tools, or named operations, for working with Things.

*Which tools retrieve to-dos, projects and areas?*
Each of the three has a retrieval tool named after it: `get_todos`, `get_projects` and `get_areas`.

*Is anything provided for tags?*
Two retrieval tools refer to tags. One is `get_tags` and the other is `get_tagged_items`.

*Does a tool exist for recent items?*
Yes, the extension includes `get_recent`. Its listing gives the name without stating what period counts as recent.

*How many search tools are there?*
There are three, all starting with `search_`. They are `search_todos`, `search_advanced` and `search_items`. The marketplace page names them but does not describe their inputs or what makes the advanced search different.

*Is there a tool whose name starts with "show"?*
The extension has exactly one, `show_item`, which stands apart from both the `get_` tools and the `search_` tools in its naming.